**Q: New to contributing to MCP. Where do I post what?**

SEP-994 (created 2025-07-17) defines three primary channels for the Model Context Protocol (MCP) project. Use Discord for real-time or ad-hoc discussion among contributors. Use GitHub Discussions when the conversation is structured and longer-form. Use GitHub Issues for anything actionable: tasks, bug reports and feature requests.

One category is handled separately from these three. Security-sensitive issues follow a process of their own, defined in the project's SECURITY.md, so a vulnerability report goes through that route. A quick chat with other contributors fits Discord, a drawn-out design debate fits Discussions, and a concrete bug fits Issues.